**A system prompt rebuilt on every turn**

An agent on Claude Opus 5.6 regenerates its system prompt with different content each turn while resending earlier `thinking` blocks, and the Claude API responds that a block "is bound to a different conversation". Removing the blocks or using `"drop_block"` (beta `thinking-binding-controls-2026-08-01`) gets one request through, yet the code that causes the mismatch is still in place. Keeping the prompt, the tools and prior messages unchanged after thinking has been produced removes the cause. That correction to the request-building code, the harness, is the lasting fix for the history-editing 400.